**Q: What should security and compliance have sorted out before Claude Code agents start rewriting our codebase?**

Anthropic's article "How to prepare for AI-driven code modernization projects" (September 23, 2026, by Jonah Ezekiel and Lexie Tonelli) lists five security and compliance prerequisites:

1. A model access path for Claude Code that is approved for source code.
2. Least-privilege access for the agentic workflow, meaning it writes only to modernization branches and holds no production credentials.
3. Secrets and PII scrubbed or masked from the modernization branch.
4. Traceability for every change, with the PR linked to an agent transcript and certificate evidence. The certificate is the set of conditions a change must meet to count as correct.
5. License and vulnerability checks on new dependencies.